**How to turn a finished task into a new Agent Skill**

An Agent Skill packages instructions for Claude in a `SKILL.md` file. A good way to get the first draft is to work through a real task and let Claude write the Skill from it. The Claude instance that helps with authoring is called Claude A.

**1. Do the task with no Skill.** Solve a problem with Claude A through normal prompting. You will supply context, preferences and procedural knowledge along the way. Notice which information you keep providing.

**2. Pick out what is reusable.** After a BigQuery analysis, the reusable context might be table names, field definitions, common query patterns and filtering rules such as "always exclude test accounts".

**3. Ask for the Skill.** A plain request is enough:

> Create a Skill that captures this BigQuery analysis pattern we just used. Include the table schemas, naming conventions, and the rule about filtering test accounts.

Claude models handle the Skill format and structure natively. You need neither a special system prompt nor a "writing skills" skill, and the reply is properly structured `SKILL.md` content with suitable frontmatter and body.

**4. Trim the draft.** Check for explanations that add nothing, and ask for their removal:

> Remove the explanation about what win rate means - Claude already knows that.

**5. Reorganize it.** Ask Claude A to improve the information architecture:

> Organize this so the table schema is in a separate reference file. We might add more tables later.

The draft is now ready for testing on related tasks with a fresh Claude instance that has the Skill loaded.